**Annotated deployment settings for a Python self-hosted worker**

An engineer preparing a Claude Managed Agents (beta) `self_hosted` deployment lists the secrets the service touches and notes, for each, where it comes from and who reads it.

`ANTHROPIC_ENVIRONMENT_KEY` begins with `sk-ant-oat01-`. A person creates it by choosing "Generate environment key" in the Console, and it covers the work queue of one environment. The code has to supply it twice:

```python
import os
from anthropic import AsyncAnthropic

environment_key = os.environ["ANTHROPIC_ENVIRONMENT_KEY"]
client = AsyncAnthropic(auth_token=environment_key)  # first use
```

The second use is the `environment_key=` argument on `EnvironmentWorker`, the helper that polls for work and executes tools. TypeScript spells the pair `authToken` and `environmentKey`. Console-generated keys do not work on Claude Platform on AWS or on Claude Models on Google Cloud (Anthropic managed), where workers use that cloud's credentials.

`ANTHROPIC_WEBHOOK_SIGNING_KEY` begins with `whsec_` and matters only when webhooks wake the workers. It verifies webhook signatures. No argument is needed in code, since `client.beta.webhooks.unwrap()` reads the variable by itself.

`ANTHROPIC_WORK_SECRET` has no line in the static settings. Unlike the environment key, nobody on the team generates it: Anthropic issues it on each claimed work item, and its reach is one session. This service runs its worker in-process, so the worker collects the secret from the work item unaided. The engineer adds a note for a future move to one sandbox per session: the secret would then be forwarded into that session's sandbox, or passed as `work_secret=` (`workSecret` in TypeScript, `WorkSecret` in Go), and never placed in an image, a shared volume or a log.